**Splitting a job between Claude models: which designs have data?**

A developer thinking of combining two Claude models in one workload may want designs that have measured results behind them. Anthropic measured two. One has an orchestrating model delegate to subagents, as in the October 2026 coding benchmark that paired Claude Opus 5.5 with Claude Haiku 5.5 subagents on Claude Managed Agents. That is the orchestrator pattern, and the other is the advisor pattern. To see each one explained, watch the Anthropic webinar "Building on the Claude Platform".